In Claude Enterprise, the term "project tag" names a label that an organization attaches to one of its claude.ai projects. It has two parts. The tag key says what kind of label it is, such as `cost_code`, and the value says which one applies, such as `CC-4410`. Reports from the Usage and Cost Analytics API can group usage and cost by these tags, a capability that is in beta and limited to Claude Enterprise organizations.